**`summary.json` is a header, not a scoreboard**

`summary.json` supplies the report header for one variant (the baseline or a round such as `v1`) in a `/claude-api hillclimb` loop on a Claude-powered app. Every field is optional.

```json
{ "description": "Enable web_search tool",
  "target": "system_prompt",
  "suspicious": "val lift not replicated on a second seed" }
```

`target` must be `system_prompt`, `skill`, `tools` or `code`. Aggregate statistics stay out of the file, since the report recomputes them from the per-case rows in `results.jsonl`.